**Design note: estimating the effect of prefix enforcement**

*Context.* Our service calls the beta Messages API (`POST /v1/messages`) and sometimes edits earlier turns before resending thinking blocks. We want to know what would change if the conversation (prefix) check were enforced on our requests.

*Signal.* We send `anthropic-beta: thinking-binding-controls-2026-08-01` and log `input_transformations` from each `BetaMessage`. The array covers both the changes made to our input and the blocks that failed a binding check but were left alone, with one entry per block in request order. The second group has type `thinking_mismatch_allowed`: a `thinking` or `redacted_thinking` block that failed the conversation check and was shown to the model anyway, since the check is not enforced for that request. Today its `reason` is always `prefix_binding_mismatch`. That value covers two cases: the preceding conversation differs from the original, or the block has no record of its conversation on a model that requires one.

*What enforcement would do.* Such a block would be removed, or the request would be rejected (`thinking.block_binding.prefix_mismatch_behavior`).

*Limits of the estimate.* The count of these entries is a floor. Unenforced, each block is checked individually. A real removal also takes the rest of that turn's consecutive thinking blocks, so enforcement could remove more than the log shows. Our dashboard labels the number "at least".

*Token accounting.* Blocks reported as `thinking_mismatch_allowed` remain in the prompt and count toward `usage.input_tokens`. Blocks removed and reported as `thinking_dropped` do not count.